**In TypeScript I push every assistant turn into the Claude tool runner myself. Any danger if one of them failed schema checks?**

Yes, and it affects PHP too. On models later than Claude 5.5, a turn whose output doesn't match your schema can stop with `schema_enforcement_failed`, and the beta tool runner ordinarily leaves that turn's tool calls alone. In the TypeScript and PHP SDKs, that protection disappears if you make the failed turn the last message through `pushMessages()` or `setMessagesParams()`: the runner then executes its calls. Check the stop reason before adding a turn, and omit the one that failed. To retry, start a new runner without it.